Matching on the user agent is not something a web application firewall (WAF) should count on to secure an MCP webhook endpoint, whether or not a standard format exists. SEP-3415, the Final proposal created on 2026-10-05 for the Model Context Protocol's Events extension, defines no such value for deliveries. It noted only that webhooks would adopt a common MCP format if one were accepted, and that format was then being discussed as SEP-1336.